Four automation keys exist at a parking-garage operator, and a stranger may have logged in to the server that links its occupancy data to Claude. The developer asks which key to cancel and where the control lives.

The link is a research preview MCP tunnel in Claude Enterprise, and its page says "Use connect tokens for this tunnel." For such a tunnel, or one that shows a **Beta token**, each active Tunnels API key is revoked whenever any of these could be exposed:

- a Tunnels API key
- a cluster
- a host
- an Owner's account

All four keys go, if all four are active. An Owner (Owner or Primary Owner) does it on the **Tunnels** page in claude.ai, using **Manage keys** under **Tunnels API**. Revoking the keys is the first move. Because a host is in question here, the team next follows the procedure for responding to a compromised MCP tunnel.